# Code review: a Claude Code policy mod written before v2.1.326

**Submitted file:** `acme-guard/hooks/register.js`, a JavaScript policy mod for Claude Code listed in the managed `prependPlugins` setting. Its stated purpose is to stop users' mods that call `$.process.run` or `$.process.spawn` and leave the rest of their plugins working.

```javascript
export function register(on) {
  on('plugin.register', async ($, e, next) => {
    const blocked = e.uses.calls.filter((c) => ['process.run', 'process.spawn'].includes(c))
    if (e.tier === 'user' && blocked.length > 0) {
      return { refuse: 'Acme policy: mods may not call ' + blocked.join(', ') }
    }
    return next(e)
  })
}
```

**What is right.** The event is the correct one. `plugin.register` arrives whenever another mod is about to load and contains the list that `claude plugin validate` prints, and a prepended mod is allowed to read it and refuse the newcomer.

**What needs changing.** The meaning of `{ refuse }` depends on the Claude Code version. Before v2.1.326 it left out only the hooks module, which matched the purpose. On v2.1.326 or later it keeps the entire plugin out, including its MCP servers and the hooks in its `hooks/hooks.json`. A user would lose parts of the plugin that the policy never meant to block.

**Requested fix.** Add one line ahead of each refusal that should stop only the mod:

```javascript
if (e.tier === 'user' && blocked.length > 0) {
  if (e.provides) return next({ ...e, provides: { ...e.provides, modules: [] } })
  return { refuse: 'Acme policy: mods may not call ' + blocked.join(', ') }
}
```

`e.provides`, which requires v2.1.326 or later, describes the plugin's parts by kind. Calling `next` with `modules` set to an empty array loads all of the plugin except its hooks module. Keep the `refuse` line, because it covers machines on earlier versions.